A data engineer loads Claude's summaries into a database column. He needs only the summary itself, and his brittle regular expression for guessing where it starts and ends keeps failing.

XML tags combined with a stop sequence solve this, as shown in the Claude Cookbook guide "Summarization with Claude" (August 2024). The prompt says "Wrap your entire summary in `<summary></summary>` tags." A stop sequence is a string that tells Claude to stop generating, so passing `</summary>` ends the reply when the summary is complete and trims the closing tag. One line of Python then drops everything up to and including the opening tag:

```python
response = client.messages.create(
    model="claude-sonnet-5-5",
    max_tokens=8192,
    messages=[{"role": "user", "content": prompt}],
    stop_sequences=["</summary>"],
)
summary = get_text(response).split("<summary>", 1)[-1].strip()
```

`get_text` is the guide's own helper for getting the reply text from the Messages API response. The engineer stores `summary` directly.